# Comparing Two Measured Migrations: What a Prompt Audit Changed

Anthropic tested the effect of auditing prompts on a support-desk evaluation, using two upgrades between earlier Claude models. An audit finds prompt text and request settings that were written for a model other than the one now running.

| Migration | Effect of the audit on cost per ticket | Effect of the audit on accuracy |
| --- | --- | --- |
| Claude Opus 4.8 to Claude Opus 5 | Lower than with unaudited prompts | Higher, outside the noise |
| Claude Sonnet 4.6 to Claude Sonnet 5 | Lower | Unchanged |

**What the rows share.** Cost per ticket fell after the audit in both migrations, and neither lost accuracy.

**Where they differ.** Only the Opus pair gained accuracy. On Claude Sonnet 5 the benefit was purely a smaller bill, so an accuracy gain is a possible outcome of an audit rather than a guaranteed one.

**The baseline on Claude Opus 5.** Before the audit, the prompts carried over from Claude Opus 4.8 cost more per ticket on the newer model and bought no change in accuracy. A team that measured the upgrade in that state would have seen only a price increase.

**Repeating this on your project.** Claude Code includes the Claude API skill, whose `prompt-audit` command inspects both a project's prompts and its request code. Start `claude` and type the command at its prompt:

```text
$ claude
> /claude-api prompt-audit
```

Don't stop your review at the prompts. Tool descriptions and skills tend to hold the same outdated patterns, and they are worth auditing as well.